**A router that keeps discarding cached context**

Inside a tabletop role-playing app, Claude Sonnet 5.5 narrates long campaigns with a large cached history. The developer wrote a small router that raises the request's thinking level for tangled plot turns and lowers it for banter. Every switch wipes out the prompt cache.

The router edits the top-level `effort` value, which controls how much the model thinks, and changing that value between requests to Claude Sonnet 5.5 invalidates the prompt cache. A per-message effort change fits better: it sets a new level partway through a conversation and keeps the cache. The feature is in beta.

It also requires adaptive thinking. If the app sends `thinking: {"type": "between_tools"}`, the setting that skips up-front thinking, a per-message `output_config.effort` that differs from the level in effect returns a 400 error. The router must use adaptive thinking to vary effort by turn.